**Q: I've worked with a few MCP connectors. Am I right that Belvo's has a tool for searching transactions as well as one for listing them?**

You're right. The Belvo MCP connector for Claude has both `open_finance_list_transactions` and `open_finance_search_transactions`. They belong to its open finance group, the six tools whose names start with `open_finance_`:

```
open_finance_list_accounts
open_finance_list_bills
open_finance_list_investments
open_finance_list_owners
open_finance_list_transactions
open_finance_search_transactions
```

Five of these are named as list tools, for accounts, bills, investments, owners and transactions. The sixth is the only one of the connector's 19 tools with "search" in its name. Belvo's listing in the Claude marketplace gives all six by name.